**Q: I run a small bakery and my homepage looks dated. If I use the Website Redesign & Landing Page Design plugin, will I just get a generic mockup with stock images and made-up prices that I have to swap out myself?**

Not according to the plugin's listing in the Claude marketplace. It says Claude looks at your page in a real browser and then builds a new version using your own photos, prices and colors. For your bakery, that means the redesign draws on your product pictures, your price list and your color scheme. The listing also describes the deliverable as "a finished HTML page," so what you receive is a web page written in HTML.